Webhook support and vault credential background refresh both arrived in Claude Managed Agents, Anthropic's fully managed agent harness, on May 6, 2026. The webhook event types included lifecycle events for sessions and lifecycle events for vaults. The background refresh applied to vault credentials of one named type, `mcp_oauth`. Managed Agents had launched in beta on April 8, 2026, with the `managed-agents-2026-04-01` header required on all endpoints.